A call to `client.Beta.Agents.Create` in the Anthropic C# SDK defines a Claude Managed Agents (beta) agent from four properties: `Name`, `Model`, the `System` prompt and the `Tools` list. The model is passed as a `BetaManagedAgentsModelConfigParams` object whose `ID` names it. The returned agent's `ID` is what later starts sessions.

```csharp
using Anthropic.Models.Beta.Agents;

var agent = await client.Beta.Agents.Create(new()
{
    Name = "Test Writer",
    Model = new BetaManagedAgentsModelConfigParams { ID = "claude-opus-5-6" },
    System = "You write unit tests.",
    Tools = [toolset], // a BetaManagedAgentsAgentToolset20260401Params built earlier
});
```